**Why `webinar_uuid` is the wrong field in a Zoom RTMS webhook**

Code that looks for `webinar_uuid` in a webinar's RTMS webhook is reading the wrong field, because the identifier there is `meeting_uuid`, the same name used for meetings. Only the event names carry the webinar prefix: the stream is announced by `webinar.rtms_started` and its end by `webinar.rtms_stopped`. The app type is a General App. This describes Zoom Webinars as documented in the Zoom plugin's RTMS webhooks reference in anthropics/knowledge-work-plugins.